**Since Claude's compaction happens server-side, I figure the server holds on to the summary and my code can forget about it. Correct?**

Not correct. The summarizing runs on the server, but the result comes back to you as a `compaction` block in the response, and you must pass that block back on later requests. The way to preserve it in TypeScript is to store the complete content array as the assistant turn of your `messages` history:

```typescript
// Keeps the compaction block
messages.push({ role: "assistant", content: response.content });
```

If you extract the reply text and append only that string, the `compaction` block is lost from the history. Extract the text for display, and keep `response.content` for the next request. Compaction is a Claude API beta feature for Fable / Mythos 5/5.1/5.2, Opus 4.6+ and Sonnet 4.6+.